**Q: We scaled up our traffic to the Claude Messages API and now some calls return `ramp_limit_exceeded`. What's a ramp limit, and what should our client do?**

A ramp limit caps how fast usage can grow. The Claude Messages API returns `ramp_limit_exceeded` with HTTP status 429 when a request to `POST /v1/messages` would exceed such a limit.

Your client should wait and then resend. The response's `retry-after` header gives the time to wait, and the request should be retried after it has passed. Identify the case by the value of `error.details.error_code` rather than by the 429 status alone, since spend-related codes such as `contract_spend_limit_reached` and `enforced_spend_limit_reached` use the same status and mean something else.